Anthropic Sandbox Runtime (srt) treats the machine's loopback (its `localhost` addresses) differently across platforms. On Windows (alpha), open loopback lets sandboxed commands reach services listening on the machine's loopback, and that behavior is the same as on macOS with `network.allowLocalBinding` turned on. Linux takes another approach: there the sandbox is given a loopback of its own.